**`get_alerts`: empty results versus failures**

`get_alerts`, a tool in the Model Context Protocol (MCP) tutorial's Go weather server, separates two outcomes that both produce no alerts. A failed fetch from the National Weather Service API returns "Unable to fetch alerts." with `IsError: true`, the `mcp.CallToolResult` field that flags a failure. A successful fetch with an empty list counts as a normal result, so `IsError` is left unset:

```go
if len(alertsData.Features) == 0 {
	return &mcp.CallToolResult{
		Content: []mcp.Content{
			&mcp.TextContent{Text: "No active alerts for this state."},
		},
	}, nil, nil
}
```